**Names of the permissions behind Safety Cases**

*Short one: which IAM permission strings gate the Safety Cases API on Claude Models on Google Cloud (Anthropic managed), and how wide is their reach?*

Five compliance permissions from the `claude.googleapis.com` service authorize it:

- `complianceReviewCases.get`
- `complianceReviewCases.list`
- `complianceReviewCases.update`
- `complianceReviewNotices.list`
- `complianceReviewItems.get`

Their reach is the whole organization: they authorize the Safety Cases API for every workspace in it. Of the three predefined roles, `roles/claude.admin` (Claude Admin) alone includes them. Callers who hold just `roles/claude.user` or `roles/claude.viewer` get an HTTP 403 error, even on the read routes. Some routes might not be available to your organization, so check feature support as well.